Captions, voice, B-roll, speaker framing, transcripts and editing presets each appear in a tool name on one Claude marketplace listing. In that order, the names are `build_captions`, `enhance_voice`, `find_broll`, `frame_speaker`, `get_transcript` and `get_editing_preset`. All six belong to the AI Producer by OpusClip connector, which, by its listing's account, creates editable talking-head videos in chat.